**When a proxy, provider or region may be blocking auto mode's review**

A proxy or gateway in the path of Claude Code self-hosted sessions has to let both the server-side review request and its results through. Where nothing sits in the path, the open question is whether the provider and region have the review, and reporting an issue is how to confirm it. These two steps answer a runner log line for `auto mode server check` ending `off reason=network_or_provider`. Self-hosted environments are a public beta on Team and Enterprise plans. The line, whose text may change by release, needs v2.1.341 or later on both runner and session.